# From Generalist to Specialist: The Idea Behind Agent Skills

Anthropic's webinar "Agent Skills: Transform Claude from Assistant to Specialized Agent" offers a mental model for understanding Skills. In this model, Claude starts out as a generalist, a conversational assistant. Agent Skills turn it into a specialist: an agent that executes complex, repeatable workflows tailored to a particular user's needs, with access to that user's tools and processes.

A Skill, in the webinar's terms, is a reusable way of encoding an organization's expertise and its unique workflows. Reuse matters to the argument because the work being targeted is repetitive work, the kind that comes back again after it has been done once.

The webinar names three kinds of work for which Skills are suited:

1. Specialized tasks
2. Repeatable workflows
3. Complex multi-step processes

Two concrete examples mark the range of what the webinar says Agent Skills can automate. One is customer prep work, and the other is enterprise document creation. Both are presented as tasks that used to take hours.

The time saving is stated as a specific figure. According to the webinar, encoding an organization's expertise into reusable Skills can transform tasks that take hours into 3-minute workflows. That number is the webinar's own claim about what automation with Skills can achieve.